**The `org:admin` token for workspace service account endpoints**

The `org:admin` scope is required on the OAuth access token used with all five workspace service account endpoints in the Claude API: List Service Account Workspace Members, and Create, Get, Update and Delete Service Account Workspace Member. Such a token comes from a workload identity federation rule or from this command:

```
ant auth login --scope org:admin
```

None of the five endpoints accepts Admin API keys.